How a stock reacted to an earnings release is measured, in S&P Global's earnings preview reports, by setting the close on the earnings date against the next trading day's close. That 1-day move is printed beside the quarter name on a dashed vertical line at the earnings date, in green if the reaction was positive and in red if it was negative. The lines overlay a full year of daily closing prices. The figure is the earnings-annotated stock price chart of the earnings-preview-beta skill's report template, produced by this helper:

```js
function createAnnotatedPriceChart(canvasId, labels, prices, earningsDates, ticker)
```